**Troubleshooting: a cheap helper model did not make a Claude app cheaper**

**Symptom.** During an eval-driven cost-reduction search, a cheap helper model was placed beside the strong Claude model that leads the task. The expected saving did not appear.

**Cause.** This arrangement is addition: the lead keeps working and the helper works next to it. To consume that cheap help, a strong lead pays about an order of magnitude in its own tokens. Cheap tokens pay only through substitution, where the cheap model takes over the work. The outcome fits the measured record, in which no team shape beat one strong model at the right effort when cost and score were weighed together.

**First fix.** Go back to a single model and use its effort level, or test whether a cheaper model can do the job by itself.

**If the executor cannot be the strong model.** The executor is the model doing the work. When it is constrained to be cheap or non-Claude, a documented exception applies and a preflight on the task's shape is worthwhile. The design that can pay is one up-front plan call by the strong model, followed by no mid-run interaction at all.

**If the executor is genuinely weak.** This is a second exception worth a preflight. Advisor models pay off below the lead's tier, subject to a floor.

These patterns were measured on representative benchmark evals, so confirm any fix on the app's own eval.